**Q: What does the "Hooks ignored" badge in the Enterprise Admin Console mean? One member has it even though her last download came from a recent Claude Code version.**

A: The **Hooks ignored** badge appears in the Team table on the Desktop usage page, which lists Claude Code settings downloads while **Report desktop usage to this organization** is on. While your saved JSON or any group's JSON has hooks, the badge marks a download by a Claude Code version before 2.1.336.

The table shows a member's latest such download in two cases: when it's the member's last download, or when it came in the 24 hours before the last download. The second case fits your member: a version before 2.1.336 downloaded the settings within a day before the recent version did.